Friday afternoon, a freelancer takes over a bakery's custom-cake order assistant. The previous developer deployed Claude in Microsoft Foundry but left no credentials in the handover notes, only portal access.

Both missing values can be read from the deployment itself. In the new Foundry portal (**New Foundry** toggle on), the freelancer selects **Build** in the upper-right navigation, then **Models** in the left pane, opens the Claude deployment, and selects the **Details** tab. **Key** is the API key to copy, and **Target URI** is the endpoint URL.

Pasting the key into the handover notes or the repository would be a mistake. Anyone who has it can make requests to Claude through the bakery's Foundry resource, so it must never be committed to version control or shared publicly. The SDK's Foundry client can read it from the `ANTHROPIC_FOUNDRY_API_KEY` environment variable.